**Add Federation Rule Workspace (Claude API)**

Add Federation Rule Workspace is the Claude API endpoint that adds a workspace to a workload identity federation rule. It is a `POST` request, and the rule is identified in the path by `federation_rule_id`:

```http
POST /v1/organizations/federation_rules/{federation_rule_id}/workspaces
```

The caller must present an OAuth access token that carries the `org:admin` scope. Admin API keys are not accepted for this endpoint.